To keep stored transcripts tidy, a garden-planning app runs a cleanup step that deletes messages with no text before each call to Claude. It also strips the empty entries the app added to make Claude work less on simple watering questions.

Those entries are per-message effort changes, a Claude API beta enabled by the `mid-conversation-output-config-2026-07-01` header:

```json
{"role": "system", "content": [], "output_config": {"effort": "low"}}
```

Such a message belongs after everything already sent, and it must stay at that spot on every later request. On models with preserved thinking, removing it, moving it or inserting it earlier in the history invalidates the thinking blocks that come after it. How the API treats those invalidated blocks is governed by the `prefix_mismatch_behavior` setting. The fix is to exempt these messages from cleanup and to append new ones at the end.